The log pipeline for a houseplant-care chatbot on Claude Platform records what the team's own servers do, but it is blind to one thing. The chatbot's workspace is encrypted with the team's key, and the developer wants to know whenever Anthropic keeps a record outside that key, and for what purpose.

The Compliance API Activity Feed supplies that signal. With customer-managed encryption keys (CMEK), Anthropic may preserve specific records under Anthropic-managed encryption in three narrow cases: a legal requirement, an exigent risk of serious harm, or a violation of Section D.4 of the Commercial Terms of Service or equivalent terms. Every instance of preservation generates a corresponding Activity Feed event, and the event carries a reason code that conveys the purpose. The developer watches the feed for these events and reads the reason code on each one to learn why the records were kept.